At an online course marketplace, an agent on Managed Agents writes quizzes, and a script publishes each one as soon as the turn reports `"end_turn"`. An instructor has just found a live quiz that breaks off after the second question.

The script trusts a value that doesn't prove success. When a safety classifier stops a turn (a streaming refusal), the session goes idle, and the `session.status_idle` event for that refused turn can still carry `stop_reason.type` `"end_turn"`. A refused turn can therefore look like a normal finish in that one field.

Before publishing, the script should look at `stop_details.type` as well as `stop_reason.type` and hold the quiz back if either is `"refusal"`. It must test `stop_details` for `null` first, since that is its value on every turn that wasn't refused and on some refused turns. This Managed Agents behavior is in beta on the Claude API and Claude Platform on AWS.